**Q: My tau2 run has been quiet for a minute and `results.json` is basically empty. I'm guessing that's normal and it isn't stuck?**

That's normal. According to the τ-bench setup guide for Anthropic's Picking the Right Model workshop, `tau2` (the CLI of Sierra's tau2-bench) creates `results.json` up front with `"simulations": []` and writes entries only once the whole run finishes, so tailing the file shows no progress. Its stdout is also heavily buffered: even a 1-task smoke test in the foreground prints nothing for 1-2 minutes before the metrics panel appears, and that silence does not mean the process is hung. For a backgrounded run, wait for the process to exit before inspecting results, for example:

```bash
until ! pgrep -f "tau2 run" > /dev/null; do sleep 3; done
```